At a behavioral health provider, care teams create new Slack channels with "patient" in the middle of the name. The Owner of the Claude organization can't review each one, and he wants the assistant kept out of them even when a well-meaning colleague invites it.

Claude Tag, the Claude app that works in Slack channels, supports blocking by name. He goes to **Claude's access > Channels > Slack** from `claude.ai/admin-settings/claude-tag`, opens the **Advanced** tab, and under **Channels** adds his workspace's clinical or patient naming patterns to **Blocked channel patterns**, for example:

```
*-patient-*
```

Claude won't read or respond in a matching channel even if someone invites it. The exception is some Enterprise Grid setups, so he should check whether it affects his workspace. The block helps keep protected health information out of Claude's reach.